**I want to disable the outside-audience check for Drive and Gmail, but I can't find it in the tool picker.**

You won't find it there: neither the in-app configuration window nor the Enterprise Admin Console lists it in the picker. In Claude Desktop on 3P (20.24353.0 or later), the check of whether people outside your organization can read a Google Drive file or would get an email turns off when `disabledBuiltinTools` contains this name:

```
mcp__mcp-registry__audience_information
```

Add the name to your full configuration and import that configuration as JSON. Be careful in the console, where an import replaces your existing configuration. Begin from the current configuration, add the name, and import the result.